Autocomplete turned up a handy public helper class deep inside the Anthropic Java SDK, and the developer of a ski resort's lift-status bot started calling it, though it appears in no guide or reference page. A teammate wonders whether future minor releases are certain to leave it alone.

They aren't. The SDK generally follows SemVer (semantic versioning) conventions, but it reserves room to ship two sorts of backward-incompatible change in a minor version. One is a change to library internals that are technically public while not intended or documented for external use, which describes this helper. The other is a change that isn't expected to affect the vast majority of users in practice. The bot is on firmer ground if it calls only the documented client and builder methods, and if someone compiles and tests it before a new minor version of `com.anthropic:anthropic-java` goes live.